Which platform lets Claude Mythos 5.2 run a batch of parts-catalog lookups from a script? A developer building a quoting tool for bicycle repair shops asks this after seeing each lookup cost a separate trip through the model.

The answer depends on programmatic tool calling, the feature that lets Claude call your tools from code in a code execution container. Claude Mythos 5.2, Mythos 5.1 and Mythos 5 all support it in three places: the Claude API, Claude Models on Google Cloud (Anthropic managed), and Microsoft Foundry (hosted on Anthropic). None of the three models is listed for it on Claude Platform on AWS.

The developer picks one of those three platforms, uses the Messages API, and adds the code execution tool at `code_execution_20260120` or later. If the project must stay on Claude Platform on AWS, a model listed there, such as Claude Fable 5.2, is the alternative.